A site reliability engineer named Tomasz wrote a log-fetching tool and sized its output for claude.ai. Now he wants to call the same tool while working from the command line, and he wonders whether the amount of output he planned for still fits.

He needs to check again, because Claude Code measures Model Context Protocol (MCP) tool results differently. In Claude Code, the maximum tool result size from an MCP server is 25,000 tokens. That number can be changed: it is configurable with `MAX_MCP_OUTPUT_TOKENS`. By contrast, claude.ai and Claude Desktop cap a tool result at about 150,000 characters, so the two limits differ in both unit and value. Tomasz can either keep his log tool's results within 25,000 tokens or adjust `MAX_MCP_OUTPUT_TOKENS` for Claude Code.